**Template: a pre-registration sheet for a Claude cost-reduction search**

Pre-registration means committing to pass and fail conditions in writing before the eval runs that they judge. This sheet covers two moments in an eval-driven search for a cheaper configuration of a Claude app. The incumbent is the configuration that a candidate must beat.

*Part A: complete before the prompt cleanup round*

- Cost bar the cleaned prompt must come in under: ______
- Predicted cost interval for each cleanup cell: ______
- Falsifier statement: "If the cleaned prompt misses the bar, the prompt lever is exhausted for this app, and we record that and stop editing."

The falsifier turns a cleanup that saves nothing into a closed finding and prevents further rounds of fruitless edits. The interval line has proved useful too. In one experiment, two cleanup cells came in over the ceilings of their registered 80% intervals, which settled the question. Comparing raw costs would not have settled it, since the cells sat within the incumbent's own identical-configuration spread, measured afterward.

*Part B: complete before the joint confirm*

The joint confirm is the last effort re-sample, testing model, prompt and effort together.

- Prompt climb finished, and any cheaper cell promoted by the single re-probe already in place: yes / no
- Runs around the chosen effort point (n>=3): ______
- Held-out cases, if any exist: ______
- Quality band: held-out score within ______ of the incumbent
- Cost margin: cheaper by more than ______, at pricing basis ______
- Mechanism: the predicted change that must show in the measurements: ______

All three gates are filled in before the confirm fires. Picking them after seeing its results is not allowed, and adoption requires passing every one.